neimo., k-ID's regulatory research plugin for children's digital safety, lists 15 tools on its Claude marketplace page. In alphabetical order, their names are `compare_regulations`, `discover_sections`, `fetch_source_content`, `get_metric_glossary`, `lookup_legal_horizons`, `lookup_market_insights`, `lookup_online_safety_resources`, `lookup_recent_updates`, `lookup_regulation`, `lookup_regulation_events`, `lookup_state_laws`, `market_profile`, `search_kb_semantic`, `search_primary_sources`, and `submit_feedback`. The list opens with `compare_regulations` and ends with `submit_feedback`.